**Core Zoom Room endpoints and their scopes**

List Zoom Rooms, Get Zoom Room profile, Add a Zoom Room, Update a Zoom Room profile and Delete a Zoom Room are the core room endpoints in the granular OAuth scopes reference of the partner-built Zoom plugin in Anthropic's knowledge-work-plugins repository. According to that reference, each one has a scope in both an `:admin` and a `:master` version. The base names are:

```text
List Zoom Rooms             zoom_rooms:read:list_rooms
Get Zoom Room profile       zoom_rooms:read:room
Add a Zoom Room             zoom_rooms:write:room
Update a Zoom Room profile  zoom_rooms:update:room
Delete a Zoom Room          zoom_rooms:delete:room
```